Mei manages a film studio's Claude Enterprise organization. Blocking the label for an unannounced project stopped Claude from opening the Word scripts, but Claude still summarized a Teams thread and a ZIP archive's folder neighbor, a plain text note, about the same project.

Microsoft Purview sensitivity label blocking in the Microsoft 365 connector, an Enterprise plan feature, covers only part of what the connector reaches. These are not checked and not blocked:

- file types other than Office, PDF, and MP4, such as text files, images, and archives
- image and text attachments on email that isn't blocked
- calendar events, Teams messages, and meeting transcripts
- SharePoint pages and lists
- files inside a folder that Claude moves, copies, or deletes
- quoted text in replies
- content Claude creates

To cut off Teams chat reading, a Microsoft Entra administrator revokes `Chat.Read`, `Chat.ReadBasic`, `ChatMember.Read`, and `ChatMessage.Read`; channel messages also need `ChannelMessage.Read.All` revoked.